**Where do I download the finance plugins for Cowork? I assumed they were in some private catalog.**

They're public. The financial services plugins for Cowork are kept in an open GitHub repository:

```
https://github.com/anthropics/financial-services
```

You add that repository to Cowork as a marketplace, and its plugins then appear in your marketplace for installation. Inside, the set is organized as one core plugin plus add-ons. The core is the financial analysis plugin. The add-ons, which build on that core, are the investment banking plugin, the equity research plugin, and the private equity plugin. Because the add-ons use shared tools and data connectors from the core, install financial analysis before the others.